**I never set a threshold for compaction. When will it kick in, and can I express it as a percentage of the context window?**

Without a `trigger`, the `compact_20260112` edit in the Claude Messages API (beta header `compact-2026-01-12`) behaves as though you had sent this:

```json
{"type": "input_tokens", "value": 150000}
```

Older context gets summarized once input tokens reach 150,000. A percentage isn't available, since `input_tokens` is the sole supported trigger type. Work out the absolute token count you want and pass it as `value`. There is a floor: `value` has to be 50,000 tokens or more. To compact earlier than the default, you could set `"trigger": {"type": "input_tokens", "value": 80000}` on the edit.